Two failures reach Marguerite's inbox from a theater playbill builder on the same afternoon. One is from linking a venue's Claude organization, the other from unlinking one, and both say `invalid_client`.

For the linking failure, Claude Platform OAuth (in beta) keeps a record. At the pushed authorization request (PAR) and token endpoints, `invalid_client` means the client ID is unknown or the client assertion, the JWT her identity provider signs, failed a claims check. The app's **Client authentication history** in the Claude Console says which check failed.

The unlinking failure won't appear there, because that history doesn't record the revocation endpoint. Marguerite has to compare the assertion with the required client assertion claims herself. For example, `iss` is her identity provider's issuer, and `aud` is the app's configured audience, not the client ID or the endpoint's full URL.